**Finding pending calls after reconnecting to a paused Managed Agents session**

A client that comes back to a paused Claude Managed Agents session needs to learn which calls, including custom tool calls run by your application, still await an answer. Look up the most recent `session.status_idle` event, which names them. If the session uses async tools, that list may be incomplete, because a waiting call might be absent from the latest idle. The list itself is in `stop_reason.event_ids`.